To call the Zoom API Get a webinar SIP URI with passcode, an app looks to two narrow classic OAuth scopes, for each of which it is the only associated API. Both are worded "Get CRC dial string with passcode". Their names are `webinar:write:sip_dialing` and, in admin form, `webinar:write:admin:sip_dialing`, as listed by the partner-built Zoom plugin's classic scopes reference in the knowledge-work-plugins repository from Anthropic.